Amara freelances as a web developer and spends her afternoons away from her desk. She often comes home to discover that one of Claude's tasks stopped hours ago to ask her which of two approaches she preferred.

Her tasks run in a Claude Code project, where Claude starts a thread for each piece of work and cloud threads keep going after the laptop is closed. Projects is in public beta on Pro, Max, Ultra, Team, and Enterprise plans. The Claude mobile app can alert her when a thread has a question. To enable it, she opens **Settings > Notifications** in the Claude mobile app and turns on the **Projects** setting. From then on, she is notified on her phone when one of the project's threads asks her something, and she can check on and steer threads from the phone.